**Q: Which models let me change `effort` partway through a conversation? Platform is Claude Models on Google Cloud (Anthropic managed).**

The feature is per-message `effort`, which you set through the `output_config` of a system message. On this Anthropic-operated platform it is in beta for ten models:

- Claude Fable 5.2 and Claude Fable 5.1
- Claude Mythos 5.2 and Claude Mythos 5.1
- Claude Opus 5.6, Claude Opus 5.5 and Claude Opus 5
- Claude Sonnet 5.6 and Claude Sonnet 5.5
- Claude Haiku 5.5

The feature's beta name is `mid-conversation-output-config-2026-07-01`. A model outside this list, such as Claude Sonnet 5 or Claude Fable 5, isn't listed for per-message `effort` on this platform.